**`compaction.triggers` keyed by model ID**

`compaction.triggers` maps each model ID to a context size in tokens, and a turn on that model compacts its history at that size. On a self-hosted Claude Managed Agents server, the setting exists only in the YAML settings file, with no environment variable. Two constraints apply to its entries: no value can be below `50000`, and each model named must support compaction. By default the trigger is about 90% of each model's context window.